`/law-student:flashcards`, a skill in the law-student plugin of Anthropic's claude-for-legal repository, can run with `--session <n>`, and its results then land in the student's study plan. Two other skills feed the plan as well. When a session of `/law-student:socratic-drill` or `/law-student:irac-practice` is completed, it appends to the plan's session history, which is kept as `session_history` in `study-plan.yaml`.

```
/law-student:flashcards --session <n>
```